**Q: A friend told me some big websites got the chance to shut Claude Duet out before it even launched. Did that really happen?**

It did. Anthropic says that before Claude Duet's launch, it contacted several large websites and gave them the option to prevent Claude Duet from visiting their sites, and some chose to. Separately, Claude Duet is designed to identify itself as an agent: its browser's requests include a distinct User-Agent header, and Anthropic publishes the public IP addresses it browses from, so sites can recognize it and decide how to treat it.